`/clear` starts a new session in Claude Code, with the user writing down what matters and beginning clean. Anthropic's April 15, 2026 session management guide offers a sample brief: "we're refactoring the auth middleware, the constraint is X, the files that matter are A and B, we've ruled out approach Y". This takes more work than `/compact`, where the model summarizes the conversation, but the resulting context is what the user decided was relevant. The guide suggests `/clear` for starting a genuinely new task.